**Letting the company login vouch for users**

Employees at a media agency sign in to Claude Desktop through Okta, then sign in again to a vendor's project connector. Sofia, the identity lead, wants the first sign-in to cover the second.

**Auto-connect with your identity provider** (`oauth.enterpriseManaged`) does this in Claude Desktop 20.10192.0 or later, for a managed MCP server set to **Bring your own client**. It applies if the organization's identity provider and the server's authorization server both support MCP's Enterprise-Managed Authorization, which Okta calls Cross App Access, so Sofia confirms support on both sides first.

Claude Desktop asks the identity provider for a signed statement of who the user is, then exchanges that statement for an access token at the server's authorization server. A statement isn't reused: each access token needs a new one from the identity provider.